**Since enabling Resumable Messages, I can get a `tool_use` stop where the calls aren't in the latest response. Is that a bug?**

That can be expected behavior. Resumable Messages is a beta feature of the Claude Messages API in which one turn can span several requests. When a request enables it, the tool calls behind `stop_reason: "tool_use"` can sit in earlier responses of the same turn.

The standard handler loops over the newest response's `content` and runs each `tool_use` block it finds, so it can miss calls that arrived earlier in the turn. For requests with this beta enabled, follow the Resumable Messages guidance on client tools, meaning tools that your code runs, in place of the standard `tool_use` steps.